A small robotics lab already keeps its build steps and coding conventions in a markdown file named `AGENTS.md`, written for the AI coding agents the students use. Tomás, a new PhD student, starts using Claude Code and is about to retype every rule into his first prompt.

He usually doesn't need to. `AGENTS.md` is a markdown file of project instructions for AI coding agents. When a repository contains one and has no `CLAUDE.md` (the instructions file a user writes for Claude), Claude Code reads `AGENTS.md` as the project instructions. Reading it directly requires Claude Code v2.1.277 or later, so Tomás should be on that version or newer.

There is an exception: in some sessions Claude can't read `AGENTS.md`. For those sessions, Tomás should import `AGENTS.md` from a `CLAUDE.md` instead.